**Reg Feed Watcher and On-demand Reg Check**

Reg Feed Watcher is a scheduled agent in the `regulatory-legal` plugin of Anthropic's Claude for Legal repository. It polls regulatory feeds and writes the Monday-morning digest. On-demand Reg Check, its counterpart in the same plugin, checks the regulatory feeds immediately and reports what is new since the last check. The on-demand agent is invoked with a command that carries the watcher's name:

```
/regulatory-legal:reg-feed-watcher
```